A warehouse team runs a Go service that drafts restocking notes. Its settings screen lets operators either switch off the model's reasoning or cap it at a fixed number of tokens. The team is moving its Messages API calls to Claude Sonnet 5.6, and neither control carries over.

Claude Sonnet 5.6 accepts only adaptive thinking, a mode in which the model determines when and how much to think. A request can't turn thinking off, and it can't set a thinking budget. Two forms are valid: leave the field out, or send this:

```text
thinking: {"type": "adaptive"}
```

In the Go SDK the field is named `Thinking`, as it is in the C# SDK. The team removes both controls from the screen and omits `Thinking` from every request to `claude-sonnet-5-6`.